A hand-configured Claude Desktop machine holds back all of an organization's Claude for Government settings until the signed-in user clicks **Allow** on a prompt. Dismissing it doesn't skip the question: Esc, **Quit**, and closing the window each quit the app, and the prompt returns the next time Claude Desktop opens. Before allowing, the user checks that the listed model inference address, labeled **Gateway base URL**, is on the agency's Claude for Government host. The window that asks is titled **Apply settings from your organization?**